Prompt engineering is one of the less exhaustive options for scaling a support chatbot built on Claude. The application architecture can evolve to match the chatbot's growing complexity, but further layers should wait until the lighter options have been considered. For prompts, that means confirming that the existing ones are being used to their fullest and optimizing them. Anthropic's prompt engineering guides help with writing the most effective prompts.